Finding waiting leads, writing follow-ups, reviving quiet leads, setting reminders, checking results and reaching the rest of GoHighLevel are each handled by a separate skill. In that order they are `find-waiting-leads`, `write-follow-ups`, `revive-quiet-leads`, `set-follow-up-reminders`, `check-follow-up-results` and `more-gohighlevel-tools`. Together these six make up the skills of MakeBox's Claude marketplace plugin, Lead Follow-Up for GoHighLevel.